# Design note: rolling out adaptive thinking on Claude Opus 4.6

**Context.** A service calls Claude Opus 4.6 through the Claude API with extended thinking, meaning `thinking.type` is `"enabled"` and `budget_tokens` fixes the budget. The calls work today, yet this mode is deprecated on Claude Opus 4.6, as it is on Claude Sonnet 4.6. The service will move to adaptive thinking, where `output_config.effort` sets the depth.

**Making the edits.** Claude can carry out the code changes through the `/claude-api` command. The prompt starts with `/claude-api migrate from extended thinking to adaptive thinking in this project` and continues with a reference to the extended thinking migration page in the Claude Platform docs. For a preview with no edits, the companion prompt starts with `/claude-api check what moving off extended thinking changes in this project`, references the same page, and closes with "Don't edit code."

**Choosing effort.** The old budget will play no part in picking a level. The team starts at the level recommended for Claude Opus 4.6 and compares levels on the service's own evaluations.

**Gate before traffic moves.** A sample of real requests runs with the new settings. Three measurements are set beside the earlier extended thinking results:

- answer quality
- latency
- `usage.output_tokens_details.thinking_tokens`

The same sample is checked for truncation. Responses that finish with a `stop_reason` of `max_tokens` call for a higher `max_tokens` or a lower effort level, since the limit must fit the thinking plus the answer.